**Code review: an effort comparison script for the Claude API**

The script under review uses the Python SDK to compare effort levels, the Claude API setting for how many tokens Claude spends on a response. Its first draft, with `client` and `prompt` defined earlier, read:

```python
for effort in ("low", "medium", "high", "xhigh", "max"):
    response = client.messages.create(
        model="claude-opus-5-6",
        max_tokens=16000,
        output_config={"effort": effort},
        messages=[{"role": "user", "content": prompt}],
    )
    print(effort, response.usage.output_tokens)
```

**Approved as written.** Effort is passed correctly through `output_config`, and it is the only value that changes between iterations.

**Change 1: report thinking tokens and time.** A full comparison prints three things per level: output tokens, thinking tokens and seconds. Put `started = time.monotonic()` just before the call, then end the loop body this way:

```python
seconds = time.monotonic() - started
details = response.usage.output_tokens_details
thinking = details.thinking_tokens if details else 0
output = response.usage.output_tokens
print(f"{effort}: {output} output, {thinking} thinking, {seconds:.1f}s")
```

**Change 2: revisit the tuple whenever the model changes.** The author plans to reuse the script with other models. Anthropic's effort comparison example lists claude-fable-5-2, claude-mythos-5-2, claude-fable-5-1, claude-mythos-5-1, claude-fable-5, claude-mythos-5, claude-mythos-preview, claude-opus-5-6, claude-opus-5-5, claude-opus-5, claude-sonnet-5-6, claude-sonnet-5-5, claude-sonnet-5, claude-haiku-5-5, claude-opus-4-8, claude-opus-4-7, claude-opus-4-6, claude-sonnet-4-6 and claude-opus-4-5-20251101 as supported. Being on that list does not mean a model offers all five levels. Look up which models support `max` and `xhigh` in the Effort documentation, and drop unsupported levels from the loop.

**Note on platforms.** The same example carries stable status on the Claude API, Amazon Bedrock, Amazon Bedrock (bedrock-runtime), Claude Platform on AWS, Microsoft Foundry and Claude Models on Google Cloud in its Anthropic managed and Google managed forms. It is marked ZDR eligible, subject to restrictions for Covered Models.